A live-quiz platform had Claude writing questions during an event that ended at 15:43 UTC. The developer passed the event's exact start and end, 10:43 and 15:43, asked for hourly rows, and found the busy final round missing.

This is how the Usage and Cost Analytics API (beta) aligns ranges. Both `starting_at` and `ending_at` are rounded down to a UTC bucket boundary, and the end is never pushed up. With `time_bucket_width=1h`, `2026-09-01T10:43:00Z` is read as `2026-09-01T10:00:00Z`, and `2026-09-01T15:43:00Z` as `2026-09-01T15:00:00Z`. The response runs from 10:00 to 15:00 UTC. Dropping `time_bucket_width` doesn't help, because both ends then round down to the hour. Moving the end to the next boundary captures the last round, as in this Python call:

```python
import anthropic

client = anthropic.Anthropic()

rows = client.beta.organization.analytics.usage.list(
    starting_at="2026-09-01T10:00:00Z",
    ending_at="2026-09-01T16:00:00Z",
    time_bucket_width="1h",
    order_by="time",
)
```